`ocon_…` is the form of a connection ID in Claude Platform OAuth linked billing. A connection is created by linking, and it ties the customer's Claude organization to a user profile (`uprof_…`) that the app owner created in their own organization to link that customer. Claude Platform OAuth is a Beta Service: prerelease software provided under your agreement with Anthropic, such as the Commercial Terms of Service, and the Service Specific Terms. Endpoints, parameters and behavior can change during the beta, and it might not be suitable for production use.